**Separating conversion figures in Ads Reporting & Optimization - Automations.app**

Automations.app makes a Claude marketplace plugin called Ads Reporting & Optimization - Automations.app, filed under Marketing and Finances. Its 18 skills are read-only, and together they cover cross-channel ads reporting, KPI (key performance indicator) normalization, pacing, creative and conversion diagnosis, attribution, and optimization recommendations. Two of those skills deal with conversions, and both work by telling Claude which things to keep distinct.

The first, `ads-conversion-event-qa`, concerns the event itself. Its description begins, "Map the business milestone to the exact platform and first-party event". The milestone is named in business terms, and Claude is directed to tie it to a specific platform event and first-party event. The description then asks Claude to distinguish initiation, successful completion, test traffic and unique conversion. Under that instruction, an action that was started is treated as different from one that was successfully completed, and test traffic is its own category.

The second, `ads-attribution`, concerns how each platform reports its results. Claude is to record the attribution window and the attribution model for every platform individually. The skill also calls for separating clicks, views and modeled results, and for separating conversions by interaction date from conversions by conversion date.

Set side by side, the two skills address different questions. `ads-conversion-event-qa` asks which event stands for the business milestone and what kind of occurrence it was. `ads-attribution` asks which window and model a platform used, and whether a conversion is dated by the interaction or by the conversion.